**How to place new hires and existing staff in the same Claude Enterprise group**

Suppose five people are joining a data team: three already use the company's Claude Enterprise (claude.ai) organization and two start next week. The Admin API handles these cases through different endpoints, both called here from the Python SDK with an Enterprise Admin API key.

*Step 1: add the people who are already members.* `POST /v1/organizations/rbac_groups/{rbac_group_id}/members` takes a `user_id`, needs the `write:rbac_groups` scope, and responds with an `rbac_group_member` object.

```python
import anthropic

client = anthropic.Anthropic()

member = client.beta.organization.rbac_groups.members.add(
    "rbac_group_01UvWxYzAbCdEfGhIjKlMn", user_id="user_01AbCdEfGhIjKlMnOpQrSt"
)
print(member.email)
```

*Step 2: invite the people who have not joined, naming the group in the invite.* The add-member call returns 404 for anyone who is not yet a member of one of the enterprise's organizations. Pass `rbac_group_ids` when creating the invite instead, and the groups are assigned when the person accepts.

```python
invite = client.organization.invites.create(
    email="newhire@example.com",
    role="managed",
    rbac_group_ids=["rbac_group_01UvWxYzAbCdEfGhIjKlMn"],
)
```

Creating an invite needs `write:members`. It also needs `write:rbac_groups` when `rbac_group_ids` is non-empty or when `role` is `managed`. Organizations whose identity provider provisions users automatically (JIT or SCIM) cannot create invites through the API.

*Step 3: interpret any 400 from step 1.* The add-member endpoint returns 400 when the user is in the group already. It also returns 400 when the group has `source_type: "scim"`, meaning that the identity provider provisioned it. Membership of such a group is changed in the identity provider.